"Define success criteria and build evaluations" is the Claude Platform guide to use for testing a multilingual Claude application. Its general evaluation methods can be applied to measure output quality in each language the application supports. An application offered in German, Korean and Yoruba would therefore set its success criteria and then evaluate all three languages, since Claude's performance varies by language.